Bike-share staff photograph entire docking stations, and a maintenance tool has Claude find the small number plate on each frame. Results were loose, so the developer began sending cut-outs. Now every marker appears near the full photo's top-left corner.

Cutting out the area was the right move. Small elements lose precision when Claude downscales an image, and cropping the region of interest counters that; so does using a high-resolution-tier model. Claude's coordinates, however, describe the crop it received, whose `(0, 0)` is the crop's own top-left corner. Add the crop origin to return to the full photo, as in this Python:

```python
crop_x, crop_y = 2100, 900  # crop's top-left corner in the full photo
full_box = [x1 + crop_x, y1 + crop_y, x2 + crop_x, y2 + crop_y]
```

A crop large enough to be resized by Claude needs its coordinates rescaled to the crop's size before the offset is added.